An unreadable model list doesn't rule out newer models on a self-hosted Claude Managed Agents server. Under the `anthropic` (Claude API) and `bedrock` (Amazon Bedrock) inference providers, that list is normally how a model released after the server gets discovered. To use such a model with no list available, add it to the server's settings yourself as a model entry, then restart the servers.